**When prompt caching is useful**

Prompt caching has one central limitation: it is only useful if an application repeatedly sends the same content to Claude. The feature saves the computational work done on an input and reuses it for later requests, so content sent a single time gains nothing. In practice the condition is met extremely frequently, since real applications built on Claude with Amazon Bedrock often include the same text across multiple requests in a session.